Your own tool goes first when Claude requests it in the same group of parallel tool calls as a web search. The Claude API's web search tool waits: the response comes back before the search has run, so no results for that query exist yet. Execute the client tool, send its result in a new request, and the API performs the search during that request. The marker for this handoff is `stop_reason: "tool_use"`, which differs from the `pause_turn` value that the API returns when it pauses a long-running search turn:

```json
{"stop_reason": "tool_use"}
```